**Can a model that uses more tokens per task still be the cheaper one? Asking about Claude Sonnet 4.6 and Claude Sonnet 5.**

It can, and this pair is a measured example. What a task costs depends on how many tokens the model uses and on the price of each token. In Anthropic's SWE-bench Pro upgrade measurements (478 coding problems, shipped defaults), Claude Sonnet 5 used more tokens per task than Claude Sonnet 4.6. Its per-token price is lower, though, and the price difference more than offset the additional tokens, so Sonnet 5 saved money overall.

A usage report showing only token volume would make Sonnet 5 look like the more expensive choice. Comparing the two models on cost per completed task shows the saving.